A fact-checker at a news outlet is examining a widely shared essay and wants to test whether Claude had a hand in the wording. Claude watermark detection, which checks text for the imperceptible watermark that supported Claude models embed, is the fitting tool, but it is in private preview. Access is open to eligible organizations such as regulators, law enforcement, media, fact-checkers, independent researchers, educational organizations, and EU civil society groups. Select enterprises that need to check marks on their own Claude outputs to meet their EU AI Act obligations can also get it. The fact-checker can register interest through the Claude Watermark Detector Access Request Form. Anthropic plans to expand access to the detection API over time.